**Two branch offices, two shopping lists**

A crane rental company is connecting Claude Enterprise to fleet servers at two sites. The gateway at the northern depot forwards encrypted traffic untouched, while the one at the southern depot decrypts it. The developer wonders whether both sites need the same preparation.

They don't. For an MCP tunnel in Claude Enterprise, a forward proxy that doesn't intercept TLS takes three steps: set the proxy's address, configure the proxy, and continue the deployment. That covers the northern depot.

If the southern depot builds images for TLS interception, the developer has more to gather:

* Docker
* cosign 3 or later
* A container registry
* A choice of certificate option
* The network team's copy of the forward proxy's root certificate authority (CA) certificate

These five items are prerequisites only when such images are built.